Two prerequisites come before any Claude Managed Agents session in Go: an existing agent and an existing environment. The program then gathers the agent reference, `environment.ID`, a title and the async tools choice into `anthropic.BetaSessionNewParams` and hands that to `client.Beta.Sessions.New`. Through Go SDK 2.16.0, write `OfBetaManagedAgentsAgents` for the agent variant.

```go
params := anthropic.BetaSessionNewParams{
    Agent: anthropic.BetaSessionNewParamsAgentUnion{
        OfBetaManagedAgentsAgent: &anthropic.BetaManagedAgentsAgentParams{ID: agent.ID, Version: anthropic.Int(agent.Version)},
    },
    EnvironmentID: environment.ID,
    Title:         anthropic.String("Quickstart session"),
    AsyncTools: anthropic.BetaManagedAgentsSessionAsyncToolsParamsUnion{
        OfEnabled: &anthropic.BetaManagedAgentsSessionAsyncToolsEnabledParams{},
    },
}
session, err := client.Beta.Sessions.New(ctx, params)
```